**Where to put the phone against an ID card**

A nursing student is standing in her kitchen with an ID card in one hand and an iPhone in the other. She wants the phone to read the card's chip, but she does not know where on the card the chip is or how the phone should be held.

Her two questions match the job of superpass-passport, a component of the Superpass plugin in the Claude marketplace. Its description begins: "Answer where the chip is in a passport or ID card, and how to hold an iPhone to read it, from Superpass's research." The answers thus draw on research by Superpass.

The description also says when superpass-passport applies: it is to be used when a person asks where the chip is in their passport or ID card. With the plugin added to Claude, the student's question about her card's chip is that kind of request.